What is stored when Claude produces schema-constrained output? Neither your prompts nor Claude's outputs are kept. Only the JSON schema stays, cached for as long as 24 hours after it was last used. Tools marked `strict: true` share the grammar pipeline and follow this rule too. These are the zero data retention (ZDR) terms for Claude structured outputs, whose eligibility is listed as qualified, with restrictions for Covered Models.